The cite-check warning in the reg-gap-analysis skill, part of the ai-governance-legal plugin in Anthropic's claude-for-legal repository, notes that fabricated or misquoted citations in filed materials have resulted in sanctions. It explains that each citation carries a source tag showing where it came from, such as `[EUR-Lex]` or `[web search — verify]`. Citations with a `verify` tag carry higher fabrication risk, and the warning says to check them first.